Reaching a feature, rendering video and receiving events are three jobs that the web and Windows versions of the Zoom Video SDK handle differently, per the singleton hierarchy guide in the Zoom plugin. For feature access, web code uses the Stream plus clients (`getMediaStream()`, `getChatClient()`) where Windows code uses helpers (`getVideoHelper()`). For rendering, the web call is `attachVideo()`, returning a VideoPlayer, while Windows relies on the Canvas API or Raw Data Pipe. For events, a web app registers `client.on('event', handler)` and a Windows app receives delegate callbacks.